Three jobs call for reaching into a Claude Managed Agents memory store (public beta) from the developer's own code: reviewing what the store holds, fixing memories that are wrong, and loading content out-of-band. Reviewing uses `list` and `retrieve`, fixing uses `update`, and seeding uses `create`. Credentials, API keys and tokens must never be written to a store, because memories are returned verbatim into later sessions that mount it. In the Python SDK these host-side calls are found under `client.beta.memory_stores.memories`.